**Reference card: values to carry from your key provider to Claude Platform**

A customer-managed encryption key (CMEK) begins at your cloud provider. You create it in AWS KMS, Google Cloud KMS, or Azure Key Vault and save the values that the setup steps tell you to copy. Only then do you register it on Claude Platform as an external key through the Admin API. Claude Enterprise, Claude Platform on AWS, and Claude Models on Google Cloud (Anthropic managed) use other setup steps.

| Provider | `type` | Other fields | What they hold |
|---|---|---|---|
| AWS KMS | `aws` | `kms_arn` | The key ARN |
| Google Cloud KMS | `gcp` | `key_name` | The full key resource name |
| Azure Key Vault | `azure` | `vault_uri`, `key_name`, `tenant_id` | The vault URI, the key name, and the vault's tenant ID |

Note that `key_name` appears twice with different contents. Google Cloud expects the whole path starting at `projects/`, while Azure expects the key name alongside a separate vault URI.

In the Python SDK, the call stays the same and only `provider_config` changes:

```python
import anthropic

aws = {"type": "aws", "kms_arn": "<key-arn>"}

gcp = {
    "type": "gcp",
    "key_name": "projects/<your-project-id>/locations/<region>/keyRings/<your-keyring-name>/cryptoKeys/<your-key-name>",
}

azure = {
    "type": "azure",
    "vault_uri": "https://<your-vault-name>.vault.azure.net/",
    "key_name": "<your-key-name>",
    "tenant_id": "<your-tenant-id>",
}

client = anthropic.Anthropic()
external_key = client.organization.external_keys.create(
    display_name="<friendly-name>",
    geo="us",
    provider_config=aws,  # or gcp, or azure
)
```

Each of the three variants also passes a `display_name` and `geo="us"`.